**Q: I assumed I could give /math-proof:solo round or wave settings, the same as siege. Is that right?**

No. `/math-proof:solo`, in the math-proof plugin for Claude Code, accepts only `DIR=path` as a setting before the problem. Round and wave settings belong to `/math-proof:siege`, the plugin's multi-agent skill. The solo skill watches for any other leading token of the form NAME=value, where NAME is a word of two or more capital letters and underscores and the value is a whole number. On seeing one, Claude is told to explain in one sentence that solo takes only `DIR=path`, to add that the problem can be given as a file path instead if the token is really part of the problem, and then to stop.